# Checklist: conditions that limit local session results in the Compliance API

Before comparing Compliance API results with expected usage, a Claude Enterprise organization can check the conditions below. Each one affects local sessions, which are conversations with Claude that run on users' machines.

**1. Is the Compliance API enabled for the organization?** Capture of local sessions is tied to that setting.

**2. Which account is the user signed in with?** Capture applies while users are signed in with their Claude Enterprise account.

**3. How does Claude Code reach Claude?** The session endpoints leave out Claude Code sessions authenticated with a Claude Console Developer API key. They also leave out sessions run through a third-party cloud platform such as Amazon Bedrock, Claude Models on Google Cloud (Google managed), or Microsoft Foundry.

**4. Is HIPAA readiness enabled?** If it is, the local session endpoints return sessions from Cowork and Claude Code and from no other product. Captured session content is stored for 30 days in such an organization.

**5. Is zero data retention (ZDR) in effect for a session?** A local session under ZDR never appears in list results. Requests for it through the retrieve endpoint or the messages endpoint return 404.

**6. Is the retrieval method the recommended one?** Anthropic recommends the Compliance API for retrieving session content. Two products have OpenTelemetry-based alternatives: Cowork offers Cowork's OpenTelemetry logging, and Claude Code offers Claude Code monitoring. With OpenTelemetry, data is pushed to a collector that the organization runs, whereas the Compliance API is queried and exported over HTTPS.